Sending `inline-tools-2026-09-15` turns on both styles of mid-conversation tool change on the Claude API: by value, where a `tool_addition` block carries the full definition, and by reference, where a block points to an existing tool. Adding `mid-conversation-tool-changes-2026-07-01` to the same request is unnecessary. The newer beta leaves the placement rules for these `role: "system"` messages as they were, including the rule that no tool change may come directly after a paused assistant turn.